Suppose a key spans an entire parent organization, while the Compliance API is turned on only for your organization and not for the parent. Calls to the Access Transparency transparency log (beta) then fail. They fail the same way when the Compliance API is not enabled, when `anthropic-version` is blank or unavailable, when a parent-organization key omits `organization_id` or the value is malformed, and when a request includes an unknown query parameter or an invalid endpoint parameter. Each of these returns HTTP `400`.